**Q: So once I've generated brand guidelines with the Brand Voice plugin, I shouldn't have to paste them in again next week when I run the enforce command. Correct?**

Correct, provided they were saved to a file. Tribe AI's Brand Voice plugin for Claude Cowork stores the output of `/brand-voice:generate-guidelines` locally, at `.claude/brand-voice-guidelines.md` in your working folder, so that `/brand-voice:enforce-voice` can find the guidelines automatically in future sessions. The condition is that you had a working folder selected when you generated them. If you chose to proceed without one, the guidelines exist only in that conversation and do not carry over to later sessions, which the generate command warns about before it begins.